**Q: I've built on Zoom Meetings before. With the Video SDK I assume I create the session ahead of time and get a numeric ID back to hand out?**

That assumption carries over from meetings, but it doesn't hold here. Zoom Video SDK sessions are created just-in-time, not in advance, according to the Video SDK skill of the partner-built Zoom plugin in anthropics/knowledge-work-plugins. A session does not exist until someone joins, and the first participant's join is what creates it. There is also no numeric meeting ID of the kind Zoom Meetings uses. What identifies a session is its topic, a string you define and pass to `client.join()`, so nothing has to be created beforehand.